A smart-home voice controller describes its lights, thermostat and other device actions to Claude on each command, though the descriptions never change. The developer is about to tag every action for reuse, one by one.

One tag is enough. With prompt caching on the Claude Messages API, `cache_control` on the last entry of the `tools` array caches that tool and all tools defined before it as a single prefix:

```json
{
  "model": "claude-opus-5-6",
  "max_tokens": 1024,
  "tools": [
    {
      "name": "set_light",
      "description": "Turn on the light in a room",
      "input_schema": {
        "type": "object",
        "properties": { "room": { "type": "string" } },
        "required": ["room"]
      }
    },
    {
      "name": "set_thermostat",
      "description": "Set the thermostat mode",
      "input_schema": {
        "type": "object",
        "properties": { "mode": { "type": "string" } },
        "required": ["mode"]
      },
      "cache_control": { "type": "ephemeral" }
    }
  ],
  "messages": [{ "role": "user", "content": "Light up the kitchen." }]
}
```

Here `set_thermostat` carries the marker, so `set_light` is covered too. The default cache lifetime is 5 minutes.